A print shop's order site is in Ruby, its invoicing in PHP and its press scheduler in C#. All three are switching Google Cloud routes to Claude, and the developer wants an old-name, new-name sheet for reviewers.

The Anthropic SDKs provide one client for Claude Models on Google Cloud (Anthropic managed) and a counterpart for Claude Models on Google Cloud (Google managed):

| SDK | Anthropic managed | Google managed |
| --- | --- | --- |
| Ruby | `Anthropic::GoogleCloudClient` | `Anthropic::VertexClient` |
| PHP | `Anthropic\GoogleCloud\Client` | `Anthropic\Vertex\Client` |
| C# | `AnthropicGoogleCloudClient` | `AnthropicVertexClient` |

The base pair behind these language-specific spellings is `AnthropicGoogleCloud` (Anthropic managed) and `AnthropicVertex` (Google managed).

The client name is only one part of a switch. Each destination offering has its own steps for moving to it, and access to it is granted through its own IAM roles.